A developer writes a small HTTP client for a real-estate research agent. It adds `managed-agents-2026-04-01` to every request. For the calls that read the change history of the agent's saved notes, he appended a second beta value, and those calls now fail with a 400.

The two headers conflict. In Claude Managed Agents (beta), the history consists of memory versions, snapshots of each change, and their endpoints sit under `/v1/memory_stores/...`. Memory store endpoints use `agent-memory-2026-07-22` in place of `managed-agents-2026-04-01`, and a memory store request carrying both returns a 400. The fix is to send only the memory header on these paths:

```
GET /v1/memory_stores/{memory_store_id}/memory_versions
anthropic-beta: agent-memory-2026-07-22
```

The Python and TypeScript SDKs set this header themselves for `client.beta.memory_stores.*` calls.